An engineer at an insurer shrinks old tool output on every turn of his Claude API agent loop and worries that the constant rewriting defeats prompt caching, which reuses tokens instead of reprocessing them.

Jagged pruning fits his case. He lets bulky results build up and drops them in one client-side pass, so the message array stays byte-identical between prunes. The Claude Cookbook's cost optimization example, published August 9, 2026, pruned only at claim boundaries with `cache_control={"type": "ephemeral"}`. That run cost $1.2820, 29% cheaper than the unmanaged loop. At the prune, context fell from 149,429 to 14,446 tokens, and 13,237 tokens of prefix were still read from cache.

If his model runs a preserved thinking check, the prune invalidates later thinking blocks and the next request can be rejected. He would then drop those blocks or use server-side edits.